**Briefing: Anthropic's two managed verification services**

*Background.* The Claude Code article "Building verification loops in Claude Code with skills", written by Delba de Oliveira and dated July 22, 2026, showed developers how to convert their manual checks into skills. The purpose was to let Claude close its own feedback loop while the developer turns to other work.

*Key term.* In a verification loop, an AI agent repeatedly checks its own work, with tests, linters or custom checks, and repairs the failures before it moves on. Packaged as a skill in Claude Code, the loop gives every session the same checks automatically, with no reliance on a human's memory.

*Managed options.* Two items on the article's list of built-in support are managed services.

Code Review, labeled a research preview, is a managed multi-agent service. It runs an automated review pass on pull requests (PRs) in the repos where it has been enabled. A developer who receives a finding has two choices. One is to fix it manually and push. The other is to close the loop by commenting @claude on the finding, which requires that GitHub Actions is already set up and configured.

Rubrics in Claude Managed Agents, labeled beta, belong to a managed agentic service. Users verify outcomes against a rubric, and a separate grader agent does the checking. When an outcome fails, it loops back for rework automatically.

*The difference.* A Code Review finding is resolved by a developer's fix or @claude comment, while a failed rubric check returns for rework automatically.